**A conversation about a tutoring app on the Claude API**

Priya and Tomás were planning how their tutoring app should handle sessions in which most student messages are quick checks and a few ask for a long proof.

"My first idea was two Claude models," Tomás said. "A small one for the quick messages, and a jump to a large one when a proof arrives."

Priya objected. "Inside a single session, that jump starts the prompt cache over. We lose the cached prefix, the earlier part of the conversation that was already cached. And for many pairs of models, the first model's thinking gets dropped. The model should be picked once per conversation."

"So one model for the entire product?"

"No. Our flashcard traffic can run on a different model from the tutoring sessions. What we avoid is switching partway through a conversation. Within one, we change effort."

Tomás asked what effort would actually alter.

"How many tokens the model spends on thinking, text and tool calls, in a mix that depends on the model. Where we run a tool loop, it usually affects the number of calls too. The per-message form lets us vary it between user turns and keeps the cached prefix, so we raise it only for the proofs."

"Something has to know that a turn is a proof."

"Right. When the student presses our 'check my proof' button, the app already knows the task type. For free-form messages we would need a classifier, and then its wait and its wrong guesses count in our results. We should also look up when a per-message change takes effect and what restrictions it has, then run the whole setup on the eval."